**How `multiagent_20261001` updates combine with the stored block**

`multiagent_20261001` is a type for the `multiagent` block, the agent field in Claude Managed Agents (beta) that lets an agent hand work to other agents. When the stored block and an update both carry this type, the API merges the update into what is stored. An omitted setting keeps its stored value, whether it sits at the top of the block or inside `subagents` or `workflows`. Lists of agents are the exception: a `predefined_agents` list in the update is not merged and replaces the stored list.